A UX researcher notices that people abandon a chat when it goes quiet, since they can't tell whether the agent is reasoning, waiting on something, retrying or finished for good. He wants a status line that tells them.

The road trip planner quickstart in anthropics/claude-quickstarts builds one from events on the Claude Managed Agents session stream, treating everything beyond the message content as a status signal:

- Thinking starts drive the activity line.
- `span.model_request_*` events drive the working state and the token stats.
- `agent.thread_message_sent`, emitted when the planner agent sends its draft itinerary to a second agent, flips the activity line to "waiting on Plan reviewer..." until the reply lands.
- `session.error` distinguishes a retry in progress from a dead turn.

All of these arrive on the one stream that the page already holds open.